**Surely the Claude API throws an error when automatic caching has nowhere to put its breakpoint? I was planning to catch that and log it.**

There is nothing to catch in that case. Automatic caching, switched on by a top-level `cache_control` field, aims for the last block of the prompt. When that block isn't an eligible cache target, the system steps backward to the closest block that is eligible and uses it, without telling you. When no eligible block exists at all, caching is skipped for that request.

Since both outcomes are silent, log the response's `usage` object instead. `cache_creation_input_tokens` counts tokens written to the cache, `cache_read_input_tokens` counts tokens served from it, and `input_tokens` is the uncached remainder processed at full price.